The invoice-chase skill in Anthropic's Small Business plugin does not depend on connectors, the links to tools such as QuickBooks, Stripe or Gmail. With none of them connected, it still works. The business owner supplies an accounts-receivable (AR) CSV as input, and the skill returns drafted payment reminders. It sums this up as "an AR CSV in, drafted reminders out".